**Requests that worked earlier now return `linked_billing_required`**

Consider a team whose organization is limited to billing customers, so Anthropic requires each of its Claude API model requests to bill a linked user profile. The team bills a profile linked to the very organization that owns its OAuth app. The requests succeed for a while, then start failing with `linked_billing_required` after the app's status changes. In Linked billing, a beta feature of Claude Platform OAuth, a limited organization may bill such a profile only while the app's status is **Testing**.